Phase 2 of the pitch-deck skill in anthropics/financial-services is content mapping. The skill tells Claude to open and visually review the PowerPoint template before modifying it, in order to understand its structure, style and existing content. Claude then identifies all placeholder areas and content boxes, maps source data to the corresponding template sections, picks out the placeholder guidance boxes (colored instruction boxes left by the task creator), and notes any data gaps or mismatches. The reference file `slide-templates.md` supplies guidance for the mapping and for resolving mismatches.